**Document storage in the "Claude with Amazon Bedrock" chatbot**

Document storage in the Model Context Protocol (MCP) chatbot project of the Claude Academy course "Claude with Amazon Bedrock" is an in-memory collection of fake documents. All of them, whether PDFs, spreadsheets, text files or markdown files, are stored in memory rather than on disk. The design keeps the project simple and focused on MCP concepts.